**Error codes to handle when reading a group's Claude Code managed settings**

*I'm adding error handling to our admin tooling. Beyond the usual HTTP failures, are there endpoint-specific codes, and where in the body do they appear?*

There are three. The Claude API's Get RBAC Group Claude Code Managed Settings endpoint (`GET /v1/organizations/claude_code/managed_settings/rbac_groups/{rbac_group_id}`) puts the code in `error.details.error_code` of the response body:

| Code | HTTP status |
|---|---|
| `cmek_feature_unsupported` | 400 |
| `cmek_key_disabled` | 400 |
| `rbac_group_managed_settings_not_found` | 404 |

Two codes share status 400, so branch on `error_code` and not only on the status. The general HTTP errors can occur as well. A `404` also results from omitting the header `anthropic-beta: ce-claude-code-managed-settings-2026-10-06` or calling from an organization not enabled for the beta. The Claude Code Managed Settings API is in beta and serves Claude Enterprise organizations only.